**Briefing for reviewers: citations and links in a pre-meeting prep doc**

A prep doc built by the pre-meeting skill of Anthropic's Claude for Financial Advisors plugin is meant to be checkable. When a connected system said where its answer came from, the doc keeps that information, so the advisor or anyone reviewing can compare a figure with the system that gave it.

**Placement.** A citation sits beside its figure, or in a numbered note under the table that the figure points to. The skill forbids moving it to another figure or dropping it.

**Content.** Every citation names its system and keeps its citation id and page. Claude is told to carry it in the form the read gave, to add the system's name if that form lacks it, and to shorten only the document's name.

**Links.** A link returned under `sources:` appears whole beside that system's name in the Data Note's **Sources and as-of** line, whatever the read's status. It appears there only: it is not repeated on a line that cites the system, and there is no separate list of links. Research platform entries are the exception and keep their links in place, with an article's title linked to its `source_url` and a chart's "View the chart" link beside the point it supports.

**Seeing the cited material.** If the advisor asks to see what lies behind a citation, Claude lists `${CLAUDE_PLUGIN_ROOT}/providers/`. When a folder there is named for that system, Claude reads every file in it and follows its guidance on showing a cited source, which adds nothing to the doc. Without such a folder or such guidance, Claude says it can't open the material from here and gives the citation and link as the doc carries them.